**Q: What's `skills-dir` in Claude Code's marketplace settings? What path do I give it?**

You give it none, because the `skills-dir` marketplace source type has no fields. Administrators use it in Claude Code's two policy lists to control skills-directory plugins. When it appears in `strictKnownMarketplaces`, the allowlist, it allows skills-directory plugins. When it appears in `blockedMarketplaces`, the blocklist, it stops skills-directory plugins from loading.

It isn't a way to add a marketplace. Writing `skills-dir` as the `source` object in `extraKnownMarketplaces` fails with `Unsupported marketplace source type`, and no input to `claude plugin marketplace add` produces it. For a marketplace stored in a local folder, use the `directory` type, which takes a `path`.